**Q: Bug? My test downgrades from `claude-fable-5-1` to `claude-fable-5` in `"error"` mode and expects a failure. It gets a 200.**

Your test expects something the Claude API doesn't do. Setting `prefix_mismatch_behavior` to `"error"` makes edits to the conversation history loud. Whether a model can read a replayed `thinking` block is decided by a separate model check, and that check has no error setting. As of 2026-09-03, a block the current model cannot read is dropped, not rejected.

Claude Fable 5 cannot read Claude Fable 5.1's blocks, so they are left out of the call. When the beta header is on, each one is reported in this form:

```
{"type": "thinking_dropped", "reason": "model_binding_mismatch", "path": ...}
```

Have the test look for that report instead of a 400.